Set `subject_prefix` in a Workload Identity Federation rule on Claude Platform to test the `sub` claim of the incoming JWT. The final character decides the mode. The value `repo:acme-corp/*` ends in `*`, so it passes any `sub` that starts with `repo:acme-corp/`. The value `repo:acme-corp/billing` has no trailing `*`, so `sub` must equal that string exactly. Letter case matters in both modes, which means a `sub` of `repo:Acme-Corp/billing` passes neither of those two values.